Zero rows come back when a data engineer at a weather-forecast service joins logged sign-offs to current security results on `organization_id` and on timestamp text.

Both join keys are wrong for the Security posture daily check in the Claude Platform Compliance API. The endpoint response's `organization_id` equals the Activity Feed activity's `organization_uuid`; the activity's own `organization_id` has the `org_` prefix. `controls[].id` equals the activity's `control`, except that an activity naming `mdm_cowork_required_organization` counts for `mdm_chat_required_organization`. Where the response shows the attestation, `attestation.attested_at` equals the `created_at` of the newest `attested`, `changed`, or `renewed` activity, compared as times, not strings.

In this Python sketch, `entry` is one item of `controls`, and `parse_time` is your own timestamp parser:

```python
same_org = response["organization_id"] == activity["organization_uuid"]
same_control = entry["id"] == activity["control"]
same_time = (parse_time(entry["attestation"]["attested_at"])
             == parse_time(activity["created_at"]))
```